Rosa, a backend developer, keeps a scratch file of things she repeats to Claude Code every morning: she is new to frontend work, she dislikes mocked databases in tests, the release freezes on Friday, and bugs live in the team's tracker.

Auto memory in Claude Code lets Claude build up this kind of knowledge across sessions without Rosa writing anything. Claude saves notes of four kinds and labels each with a `type` field in the memory file's frontmatter:

- `user`: role, expertise and working preferences, like her frontend inexperience
- `feedback`: corrections she gives and approaches she confirms, like the testing rule
- `project`: ongoing work, deadlines and decisions that the code and git history don't reveal, like the freeze
- `reference`: where outside information is found, such as an issue tracker or dashboard